Scope creep that meets no friction is one of the defining ways AI-era minimum viable products fail, according to the MVP stage chapter of Anthropic's "The Founder's Playbook: Building an AI-Native Startup." To hold the line, a founder needs a written record, made before any feature is built, of the product's job, its deliberate exclusions, and the real-user evidence that would warrant an addition. That last item is called the feature amendment criteria. The Playbook advises creating this record with Claude and calls it the scope document.